The single-agent-loop skill (Anthropic's anthropics/single-agent-loop-kit) lets a person with a long worklist ask Claude to keep going while results are clean. A change that holds, with no task worse in any rep and no route changed on a task the change should not touch, gets its check-in written to `PLAN.md`, and in this mode that counts as the person's keep. Claude stops and checks in as usual the moment a task gets worse, such a route moves, a check is skipped or a run errors. It never offers this before the first change has had a full check-in.